A product counsel finds that she cannot tell why some regulatory developments reach her as important while others appear only in a summary. She wants to know which setting decides that.

In the regulatory-legal plugin from Anthropic's claude-for-legal repository, the answer is the materiality threshold in the practice profile. It sets when a regulatory change rises to "notable", when it is "report", and when it is "digest only". The same threshold filters the output of `/reg-feed-watcher`, the skill that sweeps the watched regulators' feeds and produces the digest.

She can see the current setting by running `/regulatory-legal:customize`. The map it shows includes a "Materiality threshold" group with a one-line summary of the value, and she can choose that group if she wants to change it.